**Reference: where evidence of a history edit comes from**

A harness loses reasoning on a model with preserved thinking, for example Claude Opus 5.5 or Claude Fable 5.2, when it changes the system prompt, tools or messages that preceded a `thinking` block. Three kinds of evidence reveal such edits, ranked here from strongest to weakest.

| Rank | Evidence | What it contributes |
|---|---|---|
| 1 | The API's own diagnosis | Names the shape of the edit |
| 2 | A diff of consecutive request bodies | Shows what changed between two sends |
| 3 | The code | Shows which line made the change |

The diff and the code read come first in time, because they point to likely trouble before money is spent on replays. After the API has named a pattern, they are also what trace it to a specific line.

**Reading the API's signals.** The self-test of the Python probe `drop_block_probe.py`, which sends the `thinking-binding-controls-2026-08-01` beta, shows the two basic results:

- History replayed without edits: `input_transformations: []`.
- First user message edited: a single entry `{"type": "thinking_dropped", ...}` whose `reason` is `"prefix_binding_mismatch"`. On the Claude API, expect `pattern=first_message_rewritten` in the diagnosis header as well.

**Platform limit.** The probe works against the first-party API only and does not replay captures recorded on Amazon Bedrock or Google Cloud Vertex AI. Teams on those platforms gather the top-ranked evidence by running their own client and reading `input_transformations` from the responses.